**If Claude reviews my ClickHouse schema with the clickhouse-best-practices skill, it's supposed to point to particular rules, not just give general advice. Have I got that right?**

You have. The `clickhouse-best-practices` skill, part of the ClickHouse Best Practices plugin in Claude's marketplace, tells Claude to always read the relevant rule files and to cite specific rules. Its description marks it "MUST USE" for reviewing ClickHouse schemas, queries or configurations, so a schema review is squarely in scope. It also says the skill "Contains 31 rules that MUST be checked before providing recommendations." That count of 31 is the one in the skill's own description; the plugin's headline description gives the number as 28 best practice rules.